**`mcpPersistentAlwaysAllowEnabled` and search prompts**

`mcpPersistentAlwaysAllowEnabled` controls standing approvals in Claude Desktop on third-party (3P). When it is `false`, Claude Desktop asks before a built-in web search outside Auto mode, and the user can then allow searches for the rest of the task. The app also asks outside Auto mode when the user has set the tool to **Needs approval** on the **Permissions** tab of the server's page, under **Plugins > Your plugins > Show all**. Neither case prompts if the `websearch` entry sets this policy:

```json
"toolPolicy": { "web_search": "allow" }
```